**Q: Felt Maps plugin: which tools act on whole maps?**

Six tools in the Felt Maps plugin for Claude have names that refer to maps as a whole:

- `create_map`
- `get_map`
- `update_map`
- `delete_map`
- `list_maps`
- `share_map`

The plugin's tool list on the Claude marketplace also includes `who_am_i`, which appears first, ahead of these six. All of them belong to the Felt MCP server, which connects Claude to Felt, a GIS platform for creating, analyzing and sharing interactive maps. Layers, uploads and data sources have separate tools in the same list, such as `get_map_layers` and `browse_data_sources`.